Two colleagues disagree about a before-and-after score for their help desk agent. One suspects the two runs used different models, which would muddy the comparison. The as-tool example run of the support-desk example in Anthropic's single-agent-loop-kit kept that variable fixed. It pinned one model, `claude-opus-5`, for every variant, where a variant is one named version of the system under test. The model came from `KIT_MODEL` and was the one the earlier probe run had used. The baseline, the unchanged starting design, was measured on 2026-10-09 from 13:25 to 13:42 UTC at commit 0610370, with two repetitions of every task:

```
python3 evals/run_eval.py --variant baseline --reps 2
```

That baseline run finished with 0 harness errors.